# Design note: a commit routine built on Claude Code

**Context.** A team accustomed to Copilot is adopting Claude Code and wants a repeatable path from a change to a pull request (PR). The two tools work differently. Copilot autocompletes lines, while Claude Code is an agent: it reads files, runs commands and makes multi-file edits. The routine below therefore hands Claude Code whole tasks, using prompt templates from the Claude Code communications kit.

**Decision 1: test requests name a file and a scenario.** The template is "write tests for [file] that cover the edge cases around [scenario]." A request in this form tells Claude Code both where to work and which edge cases matter, as in "write tests for cart.py that cover the edge cases around empty carts."

**Decision 2: pre-commit checks become a skill.** A Claude Code user can create a skill by describing it in plain language. The team asks: "make me a /ship skill that runs tests and lint before commit." Skills are bundled and shared as plugins, so the team first browses with `/plugin` to see whether a suitable one already exists.

**Decision 3: small issues go from fix to PR in one request.** Claude Code accepts the whole sequence at once: "fix [issue], write a conventional commit, and open a PR with a summary." The fix, the commit message and the PR summary all come from that single request.

**Constraint.** Developers still review diffs before committing and verify changes that touch critical paths, because Claude can be confidently wrong.